**`session.status_idle` after an applied interrupt**

`session.status_idle` closes the turn that a `user.interrupt` cut short in Claude Managed Agents (beta). Once the agent applies the interrupt, the stream shows the `user.interrupt` event and the turn ends with this idle event. The `user.message` that you sent behind the interrupt then starts the agent's next turn. The idle event's `stop_reason.type` is `end_turn`, identical to a turn that finished naturally. Open workflow runs are an exception: a running one can keep the session `running`, and the idle event might not come.